In the TRES Finance plugin for Claude Code, tres-invoice-bill-matching walks through seven conversational steps: verify ERP, identify input, fetch and suggest, user picks, configure payment account and fiat, confirm and apply, and loop. The sequence is the same whether the user begins with a transaction hash or with an invoice/bill ID. On style, the skill tells Claude to stay terse, show numbered options, capture the user's pick and move on.